**Q: I've got a candidate ready to accept and need an offer letter quickly. What does Anthropic's HR Plugin need from me, and what will I get back?**

Run the `/draft-offer` slash command:

```
/draft-offer
```

Then give it four things: the role, the level, the location and the comp details. Anthropic's HR Plugin returns a complete offer letter draft containing the terms, an equity breakdown and a benefits summary. The command is described as drafting an offer letter with compensation details, start date and terms. With no integrations you provide these details manually. If you connect an HRIS and an ATS through MCP connectors, the plugin can use them for auto-fill.